**`.claude.json` options removed in Claude Code 2.0.8**

`.claude.json` lost four deprecated config options in Claude Code 2.0.8:

```
allowedTools
ignorePatterns
env
todoFeatureEnabled
```

The release notes direct users to configure these in `settings.json` instead. Besides this removal, version 2.0.8 of Anthropic's coding tool added drag-and-drop support in the IDE, so files and folders could be dropped into the chat.